**Why a replayed thinking block can become invalid**

Suppose an application using Claude Fable 5.1 alters its system prompt, changes its tool list, or edits an older message, and then resends a history containing thinking blocks. Blocks that come after the change no longer have the same content in front of them, and the Claude API does not pass them. Sometimes the request is rejected with a 400 error, but a 400 is not guaranteed, so the absence of an error does not prove the history was intact. Code needs a path for each result. The mechanism at work is the API's prefix check on thinking blocks.